# Worked example: using a Fable limit reset in Claude

Priya's Claude plan is eligible for limit resets, the offers that Anthropic gives occasionally to restore usage. Resets come in three types (five-hour, weekly and Fable limit reset), and the one shown on her account is a Fable limit reset.

**Her situation.** This week she has spent weekly usage on both Fable models and other models. Her account has a five-hour limit, and she has used most of the current session on other models. She was also billed earlier for extra usage, and she holds a usage credit balance.

**What she does.** In Claude Desktop she opens Settings > Usage, clicks "Reset for free" in the **Limit resets** section, and confirms with "Reset for free".

**The result**

| Item | After the Fable limit reset |
|---|---|
| Weekly usage spent on Fable models | Returned to her |
| Weekly usage spent on other models | Stays where it was |
| Five-hour limit | Fully refilled |
| Extra usage already billed | Not refunded |
| Usage credit balance | Unchanged |

The five-hour row is the one to notice. Priya spent that session mostly on other models, yet the limit refills completely, because the refill includes usage spent on other models. In the weekly count, only her usage on Fable models comes back. The five-hour refill applies only to accounts that have a five-hour limit.